User provisioning in Claude Enterprise comes in three forms. SCIM (System for Cross-domain Identity Management) is the recommended one, and it syncs users automatically from the organization's identity provider (IdP). Just-in-Time (JIT) provisioning creates a user at that person's first single sign-on (SSO) login; it is simple to set up but gives less control over access. Manual provisioning relies on invitations that admins manage in the Admin Console, and it is best for small, controlled pilots.